The prompt cache starts cold when your code retries a refused Claude API request on a second model. The retry writes the prompt into that second model's cache, and the write has a cost. On models that return a token, redeeming fallback credit avoids this cost. The condition is part of the rule: fallback credit applies where a token is returned, so it is not something to assume for every model in a retry list.